The target of a `user.interrupt` decides its effect in a Claude Managed Agents (beta) session that has dynamic workflow runs open. Sent with no `session_thread_id`, or with the primary thread named, it stops the agent's turn and leaves every run unended. Sent with one of a run's threads named, it stops nothing. No event that a client sends ends a run directly; the client instead asks the agent, in a `user.message`, to stop its runs.